The severity rubric in Anthropic's guide "Using LLMs to secure source code" (May 27, 2026) is applied after deduplication and has six criteria. Reachability asks whether an attacker can get to the code from a real entry point or only from internal code. Attacker control asks whether untrusted input reaches the sink intact. Preconditions covers needs like a non-default setting, a feature flag or a narrow time window. Authentication separates unauthenticated attackers, logged-in users and admins. Read vs. write asks whether data can be modified. Blast radius asks who is affected: one user or all, one tenant or the platform, userland or kernel.